The builder of a wedding-seating planner assumes that turning reasoning off makes it harmless to rewrite an old guest-list message. Earlier Claude Haiku 5.5 turns reasoned about table conflicts; the later tweaks are sent with `thinking: {"type": "disabled"}`.

The assumption is wrong. The preserved-thinking prefix check verifies that the conversation before each replayed `thinking` block is unchanged, and on Claude Haiku 5.5 it still covers blocks already in the history when thinking is disabled. An edited history sent that way, with the beta header alone, was observed to list the failed blocks as `thinking_mismatch_allowed`.

The `drop_block` mode, which drops mismatched blocks automatically, is unavailable with thinking disabled. Two fixes remain. The planner can keep the history append-only and send the revised guest list as a new message, or it can strip the thinking blocks from the edited turn onward.